**Decision guide: which Zoom Phone GET endpoint returns the data you want?**

Every endpoint below is a GET under `https://api.zoom.us/v2`, taken from the Zoom Phone inventory that ships with the partner-built Zoom plugin in Anthropic's knowledge-work-plugins repository. The name in parentheses is the operation ID, which identifies the operation. Pick by the scope of the data and by the identifier that you hold.

**You want records for the whole account.** The Call Logs tag, a group of 15 operations, offers two choices. Use `/phone/call_history` (`accountCallHistory`) for the account's call history, or `/phone/call_logs` (`accountCallLogs`) for its call logs.

**You want one call record.** Match the path to your identifier:

- With a `callHistoryUuid`, call `/phone/call_history/{callHistoryUuid}` (`getCallPath`) to get call history.
- With a `callHistoryId`, call `/phone/call_history_detail/{callHistoryId}` (`getCallHistoryDetail`) for call history detail.
- With a `callLogId`, call `/phone/call_logs/{callLogId}` (`getCallLogDetails`) for call log details.
- With a `callElementId`, call `/phone/call_element/{callElementId}` (`getCallElement`) for a call element.

**You want a user's AI call summary.** Call `/phone/user/{userId}/ai_call_summary/{aiCallSummaryId}` (`getUserAICallSummary`), which needs both identifiers. Its path has the singular `user`, whereas the other per-user call log endpoints begin with `/phone/users/`.

**You want call queue data.** Analytics are listed at `/phone/call_queue_analytics` (`callqueueanalytics`), a path with no queue ID in it. Recordings are fetched for one queue at `/phone/call_queues/{callQueueId}/recordings` (`getCallQueueRecordings`).

**You want billing information.** List billing accounts with `/phone/billing_accounts` (`listBillingAccount`), and get one account's details with `/phone/billing_accounts/{billingAccountId}` (`GetABillingAccount`). These two reads are the only Billing Account operations listed.